**How block settings reach a device**

The **Block other accounts after a member signs in** switch and the **Allowed organizations** list in the Enterprise Admin Console control which accounts Claude Desktop accepts on a device. A change to either one doesn't arrive at the moment an administrator makes it. A device gets the change when a user next uses Claude Desktop on that device while signed in to the organization.